A migration rulebook sets default translations, and some cases fall outside those defaults. Recording those cases requires the draft rulebook to exist first, which is why Anthropic's Claude Code Migration Kit schedules the work for Step 1 of a migration, once a draft RULEBOOK.md has been committed. The resulting table is called the gap inventory, and it takes its column layout from `templates/inventory.tsv`. The prompt that builds it is `prompts/02-gap-inventory.md`.